**`slack_channel` under `sources.model` and `sources.reply_mode`**

`sources.model.slack_channel` and `sources.reply_mode.slack_channel` belong to the `anthropic_beta_claude_tag_slack_workspace` data source of the Anthropic Terraform provider (public beta). In that data source, `sources` tells which settings level each value in `settings` comes from, and `slack_channel` is one of those levels. Each of the two members holds a single documented attribute, `slack_channel_id`: a read-only String giving the channel's identifier, which starts with `slch_`.

```
sources.model.slack_channel.slack_channel_id        # String, read-only, starts with slch_
sources.reply_mode.slack_channel.slack_channel_id   # String, read-only, starts with slch_
```